**I typed `! git commit` inside my Claude Code session and the security-guidance plugin did nothing. Broken?**

No, that is expected. The plugin's commit layer fires only when Claude itself runs `git commit` or `git push` through its Bash tool. Commits from your own shell are not reviewed, and that includes the `!` shell escape inside a session.

When Claude makes the commit or push, the plugin starts a deeper agentic review of the change in the background, limited to 20 commit and push reviews per rolling hour. The agentic form needs Python 3.10 or later and the Claude Agent SDK that the plugin installs on first run. Without them, it falls back to a single-shot review on first-party authentication and skips on third-party providers such as Amazon Bedrock.